**No unused parameters in a Redshift batch**

A parameter that none of a batch's statements refers to breaks a rule of the Amazon Redshift Data API: each supplied parameter has to be used somewhere in the batch. The reverse is not demanded, since a given statement may draw on only some of the values. All statements in `Sqls` read from a single shared array, with entries such as `{"name": "id", "value": "42"}` that the SQL cites as `:id`. That array is the `Parameters` field of `BatchExecuteStatement`, described in the redshift plugin of Anthropic's claude-tag-plugins repository.